**Repeated work on every turn of a tool loop**

Picture a coding agent that reads a file, runs a test, edits, and repeats. If its Claude Messages API client is stateless, the thirtieth call uploads everything from the first twenty-nine, and all of it is validated and tokenized once more. Long chats have the same pattern. The API can instead keep that history on its side briefly, letting the client send just the newest tool results or user turn. That option is the message thread, a beta feature enabled by the `thread` request field and the header `message-threads-2026-08-12`.